# Self-test: raising errors from tools, with and without the Claude tool runner

Cover the answers and try each question first. The tool runner is a beta SDK feature that executes Claude's tool loop for you.

**1. Name the three things a program does to use the tool runner.**
It defines each tool as a function, passes the list of tools to the runner method, and retrieves the final message after the loop completes.

**2. A colleague ports a Python agent that calls `client.beta.messages.tool_runner()` to Go and to TypeScript. What do they call?**
Go uses `client.Beta.Messages.NewToolRunner()` and TypeScript uses `client.beta.messages.toolRunner()`. The remaining forms are `client.beta().messages().toolRunner()` in Java, `$client->beta->messages->toolRunner()` in PHP and `client.Beta.Messages.ToolRunner()` in C#.

**3. What does this Python tool lack, compared with the idiomatic form?**

```python
@beta_tool
def list_calendar_events(date):
    return {"events": []}
```

It needs a type hint (`date: str`), a docstring with a description and an `Args:` entry for `date`, and a `str` return value, for example from `json.dumps(...)`. An optional parameter would also take a default, as in `attendees: list[str] | None = None`.

**4. Does a `@beta_tool` function need to catch its own failures?**
It does not. Raising `ValueError` is enough, since the runner wraps errors internally.

**5. In a hand-written loop, a calendar dispatcher `run_tool` raises `ValueError("Too many attendees (max 10)")` above 10 attendees and `ValueError(f"Unknown tool: {name}")` for names it does not know. The loop returns errors with `is_error: true`. A user invites 15 people. What reply is expected from `claude-opus-5-6`?**
It states that an event allows only 10 attendees, then offers either to split the meeting into two sessions or to let the user choose which 10 people to include.